After a member shows her some harmful material connected with Claude, the coordinator of a community garden in Hobart decides that she wants to lodge a complaint with the company behind the product. She is unsure whether Anthropic accepts complaints of that kind or where one would go.

Anthropic does accept them. Users can make a complaint to Anthropic about harmful material, and also about other aspects of the online safety standards. The way in is a link in the Claude Help Center article "Report a Concern: Australian DIS Standard compliance", where DIS Standard stands for Digital Industry Standard. The coordinator scrolls to "How to report content to us" and uses the complaint link at the end of that part. It is a separate link from the one for additional reporting options.